**Lab: grow a one-branch stream loop into a two-part display (Claude API, TypeScript)**

In step one, print only the answer. Given `const client = new Anthropic()`, this is the smallest useful streaming program:

```typescript
const stream = client.messages.stream({
  model: "claude-opus-5-6",
  max_tokens: 64000,
  messages: [{ role: "user", content: "Write a story" }],
});

for await (const event of stream) {
  if (
    event.type === "content_block_delta" &&
    event.delta.type === "text_delta"
  ) {
    process.stdout.write(event.delta.text);
  }
}
```

A response is made of content blocks, and a delta is an incremental piece of one block. The condition above keeps the text pieces and ignores every other event.

In step two, add `thinking: { type: "adaptive", display: "summarized" }` to the request. The `display` field matters because its default is omitted on Fable 5/5.1/5.2, Mythos 5/5.1/5.2, Opus 4.7+ and Sonnet 5+, which leaves the thinking text empty. Summaries on these models have to be requested.

In step three, replace the loop body so that each kind of block gets a heading and its own output:

```typescript
switch (event.type) {
  case "content_block_start":
    if (event.content_block.type === "thinking") console.log("\n[Thinking...]");
    if (event.content_block.type === "text") console.log("\n[Response:]");
    break;
  case "content_block_delta":
    if (event.delta.type === "thinking_delta") process.stdout.write(event.delta.thinking);
    if (event.delta.type === "text_delta") process.stdout.write(event.delta.text);
    break;
}
```

The start event names the block through `event.content_block.type`, while the delta event names its payload through `event.delta.type`.

Run the program and watch the timing. On Claude Opus 5.6, and equally on Claude Sonnet 5.6, the summary arrives only when its thinking block finishes, so nothing fills in under the thinking heading while that block is still in progress.